**Usage credits after canceling a subscription**

Usage credits aren't refunded when a paid Claude subscription (Pro, Max, or Ultra) is canceled. The balance remains on the account after cancellation. It can't be spent in that state, however, because usage credits, which pay for requests at standard API rates once included limits are used up, work only with an active paid plan.